**Two lines that make a tool's schema enforced**

To have the Messages API enforce a tool's schema on the input Claude writes, a developer adds two lines to the tool definition, one outside the schema and one inside it. Inside `input_schema`, each object gets `"additionalProperties": false`. Outside it, as a sibling of `name`, `description` and `input_schema`, sits `"strict": true`. Together they turn on strict tool use.

```json
{
  "name": "queue_stamp_request",
  "description": "...",
  "strict": true,
  "input_schema": {
    "type": "object",
    "properties": {"drawing_set_id": {"type": "string"}, "revision": {"type": "integer"}},
    "required": ["drawing_set_id", "revision"],
    "additionalProperties": false
  }
}
```